Every Monday, someone on the operations team of a fitness-coaching app opens the Claude Console, copies the request and token ceilings into a shared spreadsheet, and then lowers the ceiling for the staging workspace by hand. The team wants a script to do both jobs.

The Rate Limits API on Claude Platform handles this. It belongs to the Admin API and gives code access to the rate limits configured for an organization and for its workspaces. What it returns is the same information that appears on the Rate limits page in the Claude Console, so the spreadsheet can be filled by a scheduled job. The API also writes at the workspace level: it can set a workspace's rate limits and clear them again, which replaces the manual staging edit. All of these endpoints require Admin API credentials.